`/product-tracking-audit-current-tracking` and `/product-tracking-design-tracking-plan` are two consecutive skills in the Product Tracking Skills plugin from the Claude plugin marketplace. The audit skill takes an inventory of what the product already has instrumented. The design skill follows it and produces what the plugin's listing calls an opinionated tracking plan with explicit deltas, meaning the changes are spelled out.